A developer who once set up an encryption key in the Claude Console is now doing the same for a food-truck menu writer on Claude Platform on AWS. She expects a button to test the key first, finds none, attaches it, and gets an error.

That sequence is normal there. Claude Platform on AWS has no **Verify** step for customer-managed encryption keys (CMEK), so a problem with the key first shows when it is attached. One cause to rule out is a key policy mismatch. She prints the policy as it stands:

```bash
aws kms get-key-policy \
  --region <REGION> \
  --key-id <KEY_ARN> \
  --policy-name default
```

Then she compares the output with the policy on the setup page, corrects whatever differs, and tries attaching the key again.